A person who wants Claude to explain rooftop solar technology might ramble: "I need to know about those things people put on their roofs that use sun - those solar panel things, I think they're called." That wording names no format and no length. Replacing it with "Write three paragraphs about how solar panels work." puts the task up front. Claude Academy's "Building with the Claude API" course uses this pair to illustrate the principle of clear prompting.